**Q: How do I find out whether a specific company can use Enterprise Frontier Safeguards through our Amazon Bedrock platform? And what if they aren't listed?**

You do the lookup yourself. Get the ID of Anthropic's newest eligibility list (it starts with `elst_`), download that list to your own systems, and search it for the end customer. Your Anthropic account team has a script for this, so ask them before writing your own.

If the company doesn't appear on the list, the account team is again the contact. This check is the first part of onboarding each end customer to Enterprise Frontier Safeguards (EFS), and it comes before creating their user profile, where you attest that they are on the list.